# Good and Bad Skill Descriptions Compared

A skill for Claude is a folder built around a SKILL.md file, and the YAML frontmatter at the top of that file holds a required `description` field. Chapter 3 ("Planning and design") of Anthropic's "The Complete Guide to Building Skills for Claude" teaches the field through six samples, three good and three bad.

## The three good samples

```yaml
# Good - specific and actionable
description: Analyzes Figma design files and generates developer handoff documentation. Use when user uploads .fig files, asks for "design specs", "component documentation", or "design-to-code handoff".

# Good - includes trigger phrases
description: Manages Linear project workflows including sprint planning, task creation, and status tracking. Use when user mentions "sprint", "Linear tasks", "project planning", or asks to "create tickets".

# Good - clear value proposition
description: End-to-end customer onboarding workflow for PayFlow. Handles account creation, payment setup, and subscription management. Use when user says "onboard new customer", "set up subscription", or "create PayFlow account".
```

All three open with the job and close with a "Use when" clause that quotes what a user might say. The Figma sample also names a file type, `.fig`. The Linear sample lists three kinds of work before its triggers, and the PayFlow sample spells out the three things that the onboarding workflow handles.

## The three bad samples

| Fault named by the guide | Sample |
|---|---|
| Too vague | "Helps with projects." |
| Missing triggers | "Creates sophisticated multi-page documentation systems." |
| Too technical, no user triggers | "Implements the Project entity model with hierarchical relationships." |

None of the bad samples says when the skill should be used. The guide requires a description to include both what the skill does and its trigger conditions, so even the documentation sample, which does state a function, falls short.